**How much can the status line program in Claude Desktop print, how long can it run, and does color work?**

For `sessionStatusLine` in Claude Desktop on 3P (since 4.4212.0), Claude displays the first non-empty line that your program prints, up to 200 characters, above the message box. Color works through ANSI codes: 31 to 36 and 91 to 96 set it.

Two limits apply to each run, 10 seconds and 64 KiB of output. If the program goes past either one, Claude stops it. A script that makes a slow lookup or prints long debug output should be trimmed to fit within both.